# Runbook review: fingerprint steps before revoking a tunnel CA

A team runs an MCP tunnel in Claude Enterprise on release 3.0.0 or later. One install uses Helm, one uses Docker Compose with added hosts, and one uses the team's own server certificate. Their draft runbook for revoking an unused certificate authority (CA) drew these comments.

**Draft: "Fingerprint one install, then ask for the revocation."** Change this to each install. The Owner or Primary Owner should get the request only after all three fingerprints are printed.

**Draft: "Pipe the Helm secret straight to openssl."** The `ca.crt` key in the `mcp-tunnel` secret, in namespace `mcp-tunnel`, holds base64-encoded data, so it needs `base64 -d` first:

```bash
kubectl -n mcp-tunnel get secret mcp-tunnel -o jsonpath='{.data.ca\.crt}' | base64 -d |
  openssl x509 -noout -fingerprint -sha256 | cut -d= -f2 | tr -d : | tr A-F a-f
```

**Draft: "Run the Compose command on any host."** Specify the first host, inside the deployment directory:

```bash
sudo cat data/ca.crt | openssl x509 -noout -fingerprint -sha256 | cut -d= -f2 | tr -d : | tr A-F a-f
```

**Draft: "For our own certificate, use the latest `ca.crt`."** The right file belongs to whichever CA signed that install's deployed `tls.crt`, and it might not be the newest. An install with your own server certificate uses this command on any deployment type, run where that `ca.crt` is stored:

```bash
openssl x509 -in ca.crt -noout -fingerprint -sha256 | cut -d= -f2 | tr -d : | tr A-F a-f
```

**Draft: "The trailing filters can go."** Keep them in all three commands. They strip the label, remove the colons and lowercase the hex digits.